**`"auto"` in `PermissionMode`**

`"auto"` is a value of the `PermissionMode` type in the Claude Agent SDK for Python, added in version 0.1.57. Its addition brought the Python SDK to parity with the TypeScript SDK and with CLI v2.1.90+. Version 0.2.194 later described one limit of auto permission mode: when the CLI cannot reach the safety check, tool calls that need it are refused. That version added `ask_when_auto_mode_cannot_check`, off by default, to send such calls to `can_use_tool` instead.